The `client_platform` label on the session counters of a Claude Code self-hosted runner records where each session originated. The runner executes cloud sessions on your hosts, in public beta on Team and Enterprise plans. For Slack sessions the value is either `claude_in_slack` or `claude-in-slack`, depending on which Slack integration created the session, so a Prometheus query should match both with a regex selector:

```
claude_code_self_hosted_runner_sessions_started_total{client_platform=~"claude[-_]in[-_]slack"}
```